The Anthropic Ruby SDK (anthropic-sdk-ruby) changed its typing support in version 0.1.0-alpha.1, released on 2025-04-08. Typing manifests began to be bundled with the gem release. For Sorbet, a type checker for Ruby, the type definitions switched to tagged enums, which was listed as a breaking change, and parameter positions consistently accepted `AnyHash` types. The release also supported generics for Solargraph, a Ruby language server.